When requests from a Python application to the Claude API carry the API version `2026-10-21`, that value matches SDK 2.x of the `anthropic` package. Requests that carry the older date, `2023-06-01`, match what SDK 1.x sends. A developer who is deciding between these two dates for a Python integration is in effect choosing between the 1.x and 2.x major versions of the `anthropic` SDK.